**How a breakout config becomes Agent SDK options**

The choices that a participant writes in a breakout's `config.py` get translated into SDK options by the shared framework of Anthropic's Agent SDK workshop. Participants who know the guided demo can compare the pattern with `build_options()` in `01-guided-demo/agent.py`, because it is the same one. For the breakouts, the translation is done by `_build_options()`, spelled with a leading underscore and defined in `_shared/agent_base.py`.